Two help desk tickets arrive on the same morning from Windows users trying to install Claude Code. One quotes `The token '&&' is not a valid statement separator`. The other quotes `'irm' is not recognized as an internal or external command`. The IT administrator suspects a broken installer.

Each user simply ran the native install command meant for the other shell. The `&&` error means that the person is in PowerShell and needs the PowerShell command:

```powershell
irm https://claude.ai/install.ps1 | iex
```

The `irm` error means that the person is in CMD and needs the CMD command:

```batch
curl -fsSL https://claude.ai/install.cmd -o install.cmd && install.cmd && del install.cmd
```

For future tickets, the administrator notes that a PowerShell prompt shows `PS C:\` and a CMD prompt shows `C:\` without `PS`.